The ServiceNow connector for Claude offers two ways of working with MCP Servers. Users can take the out-of-the-box servers, which are domain-specific and built by ServiceNow App teams. They can also build custom ServiceNow MCP Servers of their own, using the ServiceNow platform capabilities that their teams use today.